**Q: I remember having to opt in to newer Claude features. Before I go hunting for the PDF opt-in and a compatible model, what do I need to enable?**

Nothing needs enabling. PDF support is a stable feature that is always on in the Messages API and always on in Managed Agents, and it is available on every Claude model. With the Messages API, you add a content block of type `document` that carries the PDF to a user message, put your question after it in a `text` block, and send the request as usual. What does vary is how a platform accepts the file. Amazon Bedrock, Amazon Bedrock (bedrock-runtime) and Claude Models on Google Cloud (Google managed) take base64 sources only, and `file_id` sources on Microsoft Foundry need a Hosted on Anthropic deployment.